**Q: Build just failed with `error CS1061` in my Claude API project. Did I install a broken copy of the Anthropic C# SDK?**

Probably not. `error CS1061: 'X' does not contain a definition for 'Y'` is the C# compiler's message for a wrong member name: the type `X` exists, but it has no member called `Y`. The message names both, so it shows you which guess to fix, and it arrives within a few seconds.

That speed makes the error useful on purpose. When you are unsure of a property in the Claude API C# SDK, put your best guess in `Program.cs` and compile. This confirms or rejects the name faster than any reflection probe, meaning a throwaway program that lists an assembly's members at run time.